`ant beta:sessions:events stream` and `ant beta:sessions:events send` are the `ant` CLI commands to reach for when a script works with a Claude Managed Agents session. They take the place of `ant beta:sessions connect` (CLI 1.32.0 or later) in automation. The reason is a requirement of `connect`: when `--web` is absent, it draws a terminal view that needs an interactive terminal, so it suits a person typing at a prompt and not a script.